"Why is this one always empty?" A ski resort operator's developer has an admin overview with a security tile per organization, and one tile never loads even though its ID is a valid UUID. That tile belongs to a Claude Console organization.

The Compliance API's Security posture endpoint (`GET /v1/compliance/organizations/{organization_id}/security_posture`) answers 404 `not_found_error` for availability reasons as well as for bad IDs. The organization may not be on Claude Enterprise, or Security posture may not be available to it, as with a Console organization. Its Security posture page may have been turned off. Security posture may be available while the endpoint still does not serve that organization. Finally, availability may not have been checkable, and only then is a later request described as able to succeed.

The developer labels the tile "no result" and avoids immediate retries.